Given only a new `path`, `client.beta.memory_stores.memories.update` renames or moves a memory, and no `content` argument is needed. The call belongs to the Python SDK's host-side methods for Claude Managed Agents memory stores (public beta), in which a memory is a text file with a `mem_...` ID. Here `mem` is an existing memory and `store` is the store that holds it:

```python
client.beta.memory_stores.memories.update(
    mem.id,
    memory_store_id=store.id,
    path="/archive/2026_q1_formatting.md",
)
```

The destination has to be free. If another memory sits there, the API answers `409 memory_path_conflict_error`.